**How a Claude Enterprise organization accepts its BAA**

Turning on HIPAA for a Claude Enterprise plan takes two document reviews and one final click, and organization settings offer no way to reverse it afterward. The Primary Owner starts the consent flow with the "Enable" button under HIPAA Compliance, found in Organization settings > Data and privacy. First comes the Business Associate Agreement (BAA), which they download and review before clicking "Next." The Implementation Guide follows, with its own download, review, and "Next." The button that ends the flow and counts as accepting the BAA is "Accept and enable HIPAA."